Four tools are available to Claude through one marketplace plugin built around the Nazi Party membership records that, according to its listing, DER SPIEGEL has made searchable. They are `search_membership_records`, `get_membership_record`, `answer_background_question` and `get_feedback_contact`. The plugin that supplies this set appears in the Claude marketplace on claude.com under the title "NSDAP Archiv - DER SPIEGEL", where NSDAP stands for the Nazi Party.